# Choosing between `estimated_overage_spend` and `attributed_list_price`

Each row from the Claude API's beta Get Skill Usage endpoint (`GET /v1/organizations/analytics/skills`; Claude Enterprise plan, `read:analytics` scope) has two monetary fields that answer different questions.

**Choose `estimated_overage_spend` to compare with spend reporting.** Overage is metered spend beyond what included seat allowances cover. The field takes each member's daily post-discount, pre-credit metered overage and allocates it across the skills that the member used. Its cost basis matches the organization's spend reporting and the Cost & Usage API, which makes the figures directly comparable. Spend without skill attribution, including member-days with no skill invocations, is absent, so skill rows add up to at most those totals. Seat-covered usage allocates $0. Claude Code, Cowork and Office Agent use request-level attribution, while claude.ai chat spend is approximated in proportion to skill-invoking messages. The result is an estimate, not a billing number.

**Choose `attributed_list_price` to see usage value regardless of funding.** It values attributed member requests at list (rate-card) price, and seat-covered usage counts. It is undiscounted and ties neither to billed spend nor to spend reporting.

**Avoid `attributed_list_price` for claude.ai chat.** Only Claude Code, Cowork and Office Agent supply request-level attribution. Chat contributes nothing, so `chat` product rows show null. Ungrouped rows cover just those three products and are null when no attributable usage exists.

**Use neither to learn what a skill adds.** Both measure the requests or messages that involved the skill, not its incremental cost; the same request would still have cost something with the skill inactive.

For periods longer than a day, either field works: both are addable across days, and date-range rollup mode (`starting_date`/`ending_date`) returns the window's sum.